Once a client meeting prep document is written, the advisor's remaining choices arrive together, uninterrupted. They can ask for a .docx or .pdf, or a longer or shorter version. With a research platform connected, they can add research on topics beyond the three searched, whether they named the topic or the data pull found it. They can also pick any number, including none, of four plainly named reads: a wealth projection, a peer or model comparison, concentration and flagged issues, and thematic and factor exposure. This closing set is specified by the `/pre-meeting` skill in Anthropic's Claude for Financial Advisors.